Earnings Analysis is the first use named in the listing for the Equity Research plugin for Claude. The example prompt given for it reads: "Analyze AAPL earnings results vs consensus estimates and highlight key takeaways". The request has two parts. It asks for a company's earnings results, here those of the ticker AAPL, to be compared against consensus estimates, and it asks for the key takeaways to be highlighted.